# Design note: a shell helper for updating Google-managed data controls

**Purpose.** The helper wraps Update Google-Managed Data Controls, a beta endpoint of the Claude API. The endpoint turns a user profile's data control on or off, or changes the key or bucket set for a region, for Claude on Google Cloud's Agent Platform. The helper's arguments are the user profile ID (`uprof_...`), which fills the `user_profile_id` path parameter, and a JSON body.

```bash
update_data_controls() {
  curl "https://api.anthropic.com/v1/user_profiles/$1/providers/google/data_controls" \
    -H 'Content-Type: application/json' \
    -H 'anthropic-version: 2026-10-21' \
    -H 'anthropic-beta: user-profiles-2026-09-04,google-managed-data-controls-2026-09-01' \
    -H "Authorization: Bearer $ANTHROPIC_API_KEY" \
    -d "$2"
}
```

**Headers.** Four headers are fixed in the helper: the JSON content type, API version `2026-10-21`, bearer authorization from `$ANTHROPIC_API_KEY`, and an `anthropic-beta` value that lists both `user-profiles-2026-09-04` and `google-managed-data-controls-2026-09-01`. The endpoint accepts one more, `anthropic-workspace-id`, which is optional and is left out of this version.

**Output.** The POST returns a `BetaGoogleManagedDataControls` object, and the helper prints it unchanged. In Anthropic's example 200 response, the object's `type` is `"google_managed_data_controls"`, and its other fields are `user_profile_id`, `updated_at`, `bucket_label_value`, `cmek` and `storage`.

**What callers parse.** The field name `type` occurs at two levels, so scripts must read the nested one to see a control's state. `cmek`, the customer-managed encryption key control, has a `type` and, in that example, a `retired_keys` list whose entries hold `external_key_id`, `region` and `expires_at`. `storage`, the customer-owned storage control, has a `type` and a `retired_buckets` list. That list is empty in the example, so callers should handle an empty array.